**The files of a minimal Claude Code mod**

A minimal Claude Code mod is one directory, named `gallery` in this example, with two directories inside it, `.claude-plugin` and `hooks`. Three files complete it:

```text
gallery/.claude-plugin/plugin.json
gallery/hooks/hooks.json
gallery/hooks/register.js
```

`plugin.json` is the manifest. `hooks.json` names the entry point, which is the module holding the mod's code. `register.js` is that code, written in JavaScript. The manifest lives under `.claude-plugin`, and the other two files live under `hooks`.